Nobuhle has been handed a ticket to connect her team's internal tool to Glean, and she has never built against it before. She works in Claude most of the day and wants a way to look up how Glean's interfaces work while she plans the job.

The Claude marketplace lists a plugin for this called Glean Dev Docs, marked as Anthropic verified. It searches the public Glean developer documentation, which is the material Glean publishes for people building with its product. The coverage includes APIs (programming interfaces), SDKs (software development kits), MCP and integration guides.

Her ticket is an integration, so the integration guides and API material fall within what the plugin searches. She finds its listing at https://claude.com/marketplace/plugins/glean-dev-docs. The documentation it is described as searching is the public set for developers.